Consider an Idira Secure Workload Access (SWA) workload that talks to both the Claude API and another service. If a single JWT-SVID (SWA's identity token) names both as audiences, the other service could take that token and present it to Anthropic through Workload Identity Federation. The token used for Claude should therefore be requested for Anthropic alone. The value to request is also the one that a federation rule checks for when its `audience` field is absent: `https://api.anthropic.com`.